A marketing coordinator complains that a brief her colleague added to Claude won't open for her. The workspace administrator needs to learn whether the file was deleted or she was refused access.

File events appear in the Compliance API's activity feed, `GET /v1/compliance/activities`, under types that include:

- `claude_file_uploaded`: a file was uploaded.
- `claude_file_deleted`: a file was deleted.
- `claude_file_viewed`: a user viewed a file in Claude.ai.
- `claude_file_access_failed`: a user was denied access to a file in Claude.ai.
- `claude_file_imported`: Claude downloaded a file, or part of one, from a connector.
- `claude_file_text_extracted`: text was extracted from a user-added file that had a Microsoft Purview sensitivity label.

The administrator compares the two likely causes:

```http
GET /v1/compliance/activities?activity_types[]=claude_file_deleted&activity_types[]=claude_file_access_failed
```

The text-extraction type describes only files with a Purview label.